`GET /v1/organizations/rbac_groups/{rbac_group_id}/members`, the Claude Enterprise Admin API endpoint for listing a group's members, returns only people who are current members of the enterprise's organizations. As a result, a page can hold fewer entries than the requested `limit` while `has_more` is `true`. Counting the entries on a page therefore doesn't tell you whether the list has ended.